Tomás owns a roofing company and has three sentences written down about what he wants from Bing search ads: more quote requests, a modest monthly spend, and customers from nearby towns. He doesn't know how to turn those notes into a full plan.

A short brief like his is the starting input for `microsoft-campaign-build`, one of the skills in the Microsoft Ads Skills by PaidSync.ai plugin on the Claude marketplace. From the brief, the skill plans a complete Microsoft Advertising (Bing Ads) Search campaign. The plan includes the conversion goal, the budget and bid strategy, locations and location intent, networks, and ad groups organized by theme. His wish for quote requests falls under the conversion goal, his spend under budget, and his nearby towns under locations. According to the plugin's listing, its skills ask for approval before making any change.